Which software made a request, and which organization made it, are revealed by different parts of a call from a self-hosted Claude Managed Agents server. On calls to the Claude API, the server's credential identifies the organization. The software and its version appear on all model calls and model-listing requests, in a header that doesn't itself identify the deployment. Where it reaches Anthropic, as on Claude API and Microsoft Foundry calls, Anthropic can count self-hosted usage with it. This is the `User-Agent` header.